`output_config`, including its effort setting, can differ between turns of a Claude API conversation with no effect on thinking blocks produced earlier. The `thinking` configuration of the request enjoys the same freedom. Preserved thinking verifies each replayed `thinking` block against the prefix that came before it, and today neither of these two settings is counted as part of that compared prefix.